SEP-1699, the Model Context Protocol proposal created on 2025-10-22 that lets Streamable HTTP servers disconnect server-sent events (SSE) streams at will, assesses backward compatibility for mixed deployments. For a new client connecting to an old server, it reports no changes and no backward incompatibility. The proposal has Final status and stands as a historical record, with the current MCP specification as the authority on requirements.